**Q: When I fetch a SPIFFE JWT for the Claude API, I have to name an audience. Is that something specific to my organization, or maybe my trust domain?**

Neither. For Anthropic's Workload Identity Federation (WIF), the audience you request for a JWT-SVID, the signed JWT carrying your workload's SPIFFE identity, is always this fixed value:

```text
https://api.anthropic.com
```

The SPIFFE Workload API makes the caller supply the audience at fetch time, so you set it yourself. Use the value in each of these places:

- the `jwt_audience` setting, if spiffe-helper fetches the token
- the `FetchJWTSVID` call, if your code calls the Workload API
- the `audience` matcher in the federation rule on the Anthropic side